**Adding a memory to a Bedrock memory store in Go**

To put a new memory into a Bedrock memory store, a request goes to `POST /v1/memory_stores/{memory_store_id}/memories`. Go developers using anthropic-sdk-go make that request with the beta call `client.Beta.Bedrock.MemoryStores.Memories.New`. The store's ID is the argument that follows `ctx`, and the last argument is an `anthropic.BetaBedrockMemoryStoreMemoryNewParams`. The result is an `*anthropic.BetaManagedAgentsMemory`, returned alongside an error value to check.

```go
// params is an anthropic.BetaBedrockMemoryStoreMemoryNewParams
memory, err := client.Beta.Bedrock.MemoryStores.Memories.New(ctx, memoryStoreID, params)
```